**Requests that can't be sent without a resumption token**

Some request shapes need a token. One is a `messages` array whose last item is an unfinished `thinking` block, a server tool result or a server tool call. Another is a message thread continue request that follows a paused response and leaves `messages` empty. Add the token if you hold it, and otherwise take one of the no-token recovery paths. With Claude Platform's Resumable Messages beta, omitting it yields a 400 error coded `resumption_token_required`.